**A reworded description on turn twelve**

Improving one sentence of a tool description halfway through a Claude API conversation looks harmless, yet the next request can reuse nothing from the prompt cache. The loss covers all cached content, not only the part near the change. Position explains it: the edited text belongs to the `tools` array, and that array forms the very beginning of the prompt prefix that caching depends on. Because of this cost, the normal practice is to settle `tools` at the start and leave it unchanged until the conversation ends.